A page that can't be displayed inside Claude Desktop's Code tab stopped appearing as an empty area as of the 2026-07-14 release. A clear message took the place of the blank page, along with a way to open that site in your own browser. This arrived in v1.21459.0 together with a browser-style address bar, and both additions belong to the Code preview pane.